`Anthropic.Beta.BetaToolUseBlock` is one of three beta types that a manual browser toolset loop uses in the Anthropic TypeScript SDK. It types the calls filtered out of Claude's response. `Anthropic.Beta.BetaMessageParam` types the conversation history, and `Anthropic.Beta.BetaToolResultBlockParam` types the answers. The matching Python loop, also written without the tool runner, imports two types from `anthropic.types.beta`: `BetaMessageParam` and `BetaToolResultBlockParam`. The browser toolset itself is in beta.

```typescript
const messages: Anthropic.Beta.BetaMessageParam[] = [
  { role: "user", content: "Open example.com" }
];
const results: Anthropic.Beta.BetaToolResultBlockParam[] = [];
```